Andre knows his gateway drops the `safeguards` request field, but auto mode in Claude Code still works for his team, so he moved the ticket to the backlog.

It works because of a temporary fallback. Server-side classifier review in auto mode pairs an `anthropic-beta` value, currently `dangerous-tool-use-2026-09-03`, with `safeguards`, and returns `safeguard_results`. Claude Code can fall back to its own classifier requests when the pair or the results are removed, when tool-use IDs are rewritten, or when a `400` names the value or field.

That fallback ends on February 16, 2027, in Claude Code v2.1.345 or later. From v2.1.319, `ANTHROPIC_BASE_URL` sessions with feature-flag fetching turned off by a variable can already have no fallback. Cut-short or unreadable responses end in denials with no verdict.

Andre should forward the header and field unchanged and return responses and streaming events unchanged.